**`sources.model` and `sources.reply_mode` in `anthropic_beta_claude_tag_slack_channel`**

`sources.model` and `sources.reply_mode` are read-only attributes of `anthropic_beta_claude_tag_slack_channel`, the data source in the public beta Anthropic Terraform provider that reads a Slack channel set up for Claude Tag. Each one names the settings level from which the matching value in `settings`, either `model` or `reply_mode`, comes. Both contain six nested attributes, one for each level: `default`, `slack_channel`, `slack_default`, `slack_grid_channel`, `slack_parent_channel` and `slack_workspace`.

```hcl
data "anthropic_beta_claude_tag_slack_channel" "example" {
  id                = "slch_..."
  include_inherited = true
}

output "model_source" {
  value = data.anthropic_beta_claude_tag_slack_channel.example.sources.model
}
```